**Name of the fallback state's index accessor, per language?**

*Polyglot backend. Need to read which fallback entry a conversation is on.*

For the Claude SDKs' client-side refusal fallback middleware (beta), `BetaFallbackState` exposes the position of the entry that took over under these names:

- Python, TypeScript, PHP, and Ruby: `index`
- C#: `Index`
- Go: `Index()` and `SetIndex()`
- Java: `index()`

In Go, for example, copying the position into a new state looks like this:

```go
saved := state.Index()

next := &betafallback.BetaFallbackState{}
next.SetIndex(saved)
```

Because the state is kept in memory, this index is what you store to continue in a different process. A state used with a shorter fallback list raises an error. The Rust SDK and the `ant` CLI don't have the middleware at all.